The loop over a Claude API stream has finished; where is the complete response? In the C# SDK, it comes from the aggregator that collected the events. For a loop written as `await foreach` over `client.Messages.CreateStreaming(parameters).CollectAsync(aggregator)`, where `aggregator` is a `MessageContentAggregator`, the statement after the closing brace is:

```csharp
Message message = aggregator.Message();
```

Calling `.Aggregate()` on the stream at this point would be the wrong move, because another pass over it sends a new request. The `Message()` method gives the SDK-built result of the pass already made.